The `anthropic-version` header is an optional string on Remove User (`DELETE /v1/organizations/users/{user_id}`), the beta Claude API endpoint for removing a member from an organization. A request may include it or leave it out. The standard curl example for the endpoint does include it, with the value `2026-10-21`:

```bash
curl https://api.anthropic.com/v1/organizations/users/$USER_ID \
    -X DELETE \
    -H 'anthropic-version: 2026-10-21' \
    -H "Authorization: Bearer $ANTHROPIC_API_KEY"
```